Terraform's `removed` block is the gentler of two ways to take a Slack channel out of a Claude Tag configuration. Written with `destroy = false`, it ends Terraform's management while the channel stays in Claude Tag. The other way is destroying the `anthropic_beta_claude_tag_slack_channel` resource, which removes the channel from Claude Tag and deletes its settings, sessions, memory, and other Claude Tag data. That deletion can't be reversed. Both methods use Anthropic's Terraform provider, which calls the Claude Tag API, a beta available only to Claude Enterprise organizations.